**Q: I want to fix something in a part of MCP that doesn't seem to have anyone assigned to it. Is it just orphaned? Who would even review my change?**

It isn't orphaned. In the Model Context Protocol (MCP) project, components without dedicated maintainers, such as documentation, fall under the responsibility of the Core Maintainers, the group that drives the project's overall direction.

For you as a contributor, the process is the ordinary one. These components follow the standard contribution guidelines, so you make your change through a pull request. Maintainers handle the review. If the change is significant, they escalate it to Core Maintainer review.